**Keeping a backdrop across reloads and resumes**

A backdrop in the Desktop app's Code tab is lost when the Claude Code mod that set it reloads, and `--resume` doesn't preserve it either. The mod handles this by requesting the backdrop from its `session.start` hook. On Claude Code v2.1.323 or later, the request is the `$.theme.set` call shown here, where the author-chosen name of the backdrop that the mod's hook draws goes in `scene`.

```javascript
await $.theme.set({ backdrop: { scene: 'night-sky' }, overrideColorScheme: 'dark' })
```